The control plane, in the recommended Claude Managed Agents setup, means creating and updating agents and environments, and the Anthropic CLI (`ant`) owns it. Its counterpart is the data plane, which means running sessions with a stored agent ID. Application code owns that side. In a Go project, `ant apply` syncs the version-controlled definitions, while the program uses the Anthropic Go SDK's `client.Beta.Sessions.New` to start sessions against the saved ID.